**Q: I figured that if we skip Slack, the gap and comment tracking in regulatory-legal stop working too. Correct?**

Not quite: only the notifications depend on Slack. In this claude-for-legal plugin, owner notifications need a Slack MCP server in your environment. Those notifications are gap assignments, due-date reminders, and NPRM (notice of proposed rulemaking) alerts. If no Slack MCP server is present, the gap tracker and the comment tracker both keep working. The notifications simply won't post, and the skills flag ungated items in the status report instead.